**Editing a request that redeems fallback credit**

Redeeming credit after a refusal on Claude Platform means resending a request that still matches the declined one. The credit token you attach is subject to a set of fields that must match, so every modification has to be one those rules allow. One deletion is required, not optional: a retry on `claude-opus-4-8` after a Claude Opus 5 refusal, or any other retry with a token, drops the `fallbacks` field.